# Worked example: opening an MCP SEP for task cancellation

Suppose an author wants to propose task cancellation for the Model Context Protocol (MCP) as a Specification Enhancement Proposal (SEP), the design document MCP uses for protocol changes.

**Create the file.** In the `modelcontextprotocol/modelcontextprotocol` specification repository, the author copies the template to a file numbered `0000` and fills it in:

```bash
cp seps/TEMPLATE.md seps/0000-task-cancellation.md
```

**Open the pull request.** Its title follows the form `sep: <description>`, here `sep: propose task cancellation`. An author outside the `modelcontextprotocol` GitHub organization asks the working group's leads or the sponsor to open the pull request and name them as the author.

**Adopt the number.** GitHub assigns PR #1850, so the proposal is SEP-1850. The author renames the file, updates the header, and regenerates:

```bash
git mv seps/0000-task-cancellation.md seps/1850-task-cancellation.md
npm run generate:seps
```

Skipping the second command makes the `check:seps` CI job fail. These edits go in a follow-up commit, with no amend or force-push, and the PR title becomes `sep(SEP-1850): propose task cancellation`. Any later pull request about this SEP uses `SEP-1850` as its scope and links to the SEP in its description.

**Record the sponsorship.** After a working group or the Core Maintainers agree to sponsor the proposal, the pull request is marked ready for review. The `Sponsor` header names the person who acts for the sponsoring group, in a form such as `Name (@handle), on behalf of the Transports Working Group`. That person sets the status to `draft`, and review proceeds in the PR comments.